Someone with an existing LLM evaluation suite may doubt whether it is reliable, or may want to know which Claude model and inference settings deliver the most quality per dollar and per second on their own task. The second question is answered by a parameter sweep, meaning repeated runs of the eval across models and settings. Both needs, the audit and the sweep, are the stated use cases of the eval-audit-and-sweep skill from Anthropic's "Picking the Right Model" workshop.